An application built with the Claude API may handle only particular types of tasks and depend on its exact inputs being known, which generally narrows the experience it can offer users. Those limits are downsides of running a series of Claude calls fixed in advance, the approach called a workflow. Compared with an agent, in which Claude formulates its own plan for using tools, it has far less flexibility.